**Should an account brief prompt in Claude Cowork stick to public sources?**

My thinking was that I already know what's in our CRM, so I only list the 10-K and LinkedIn. Is leaving Salesforce out a mistake?

**Answer:** Put it in. Naming an internal source such as Salesforce next to public ones such as the 10-K and LinkedIn changes how the brief is ordered. It opens with where you left off with the account, then layers the public signals on top, and not the other way around. A source line that mixes both kinds looks like this:

```
Pull from Salesforce, recent news, the 10-K, their exec LinkedIn posts, and our last call notes.
```

Add the Salesforce connector in Claude Cowork so Claude can work directly with that system.